# How the run1-toml difference report judged two translations

Anthropic's code-migration-kit-with-claude-code repository preserves artifacts from the kit's first dogfood run, which migrated the Python library toml 0.10.2 to TypeScript. One of them, `examples/run1-toml/diff-report.md`, compares two translations of `toml/encoder.py`. Translation A followed the rulebook, the set of translation rules for the migration. Translation B was a scratch baseline that reached its answers independently.

Before comparison, both translations were normalized with prettier. Naming convention (B used camelCase) and pure formatting were excluded. Behavioral claims were checked by executing the Python original and a faithful extraction of A's string logic, so the outputs quoted in the report are actual, not predicted.

Each difference received one of four verdicts:

- **rulebook right**: A's rulebook-derived answer wins.
- **native right**: B's independent answer wins.
- **both defensible**.
- **both wrong**.

Gaps exposed in the rulebook became numbered amendments.

Two rows show the verdicts that name no winner. For a leading control character, Python's `_dump_str('\x01')` raises IndexError. A silently returned `"01xundefined"`, because an out-of-bounds `parts[1]` in JavaScript yields `undefined`, while B intentionally left the parity baseline and returned valid output. The report ruled both wrong. No rule covered Python's raising index access versus JavaScript's silent `undefined`, so A's defect passed the TypeScript compiler (tsc) unflagged, which led to Amendment 2.

The dead `u`-prefix strip at lines 90-91 of the Python file was ruled both defensible. A ported it 1:1 because rulebook section S0 forbids deletion, and B removed it. The report found the code provably dead under both implementations, said that keeping it buys only line alignment for diff debugging, and judged S0's blanket ban to be doing low-value work there.